**`register(on)` in a Claude Code mod**

`register` is the function a mod's hooks module exports, and Claude Code calls it when the mod loads. A mod is a Claude Code plugin (v2.1.287 or later) whose code lives in a JavaScript or TypeScript entry file, the hooks module, such as `hooks/register.js`. Claude Code hands `register` a function named `on`. Every call to `on` registers one hook, meaning an event handler, for the event named in its first argument.

```javascript
export function register(on) {
  on('tool.call', async ($, e, next) => {
    return next(e)
  })
}
```